Penetration testing by red teams and by an external firm is part of how Anthropic says it checked the security of its proactive agent app. The company runs adversarial tests against the app's security infrastructure, and its public bug bounty program extends to the app too. The product that went through this testing is Claude Duet.